`tool_use`, `pause_turn` and `compaction` are the only stop reasons after which the C# SDK's tool runner does not exit. A stop reason is the value on a Claude API response that says why the turn ended, and the tool runner is the SDK's beta helper for the agentic loop. Any other stop reason ends the loop, even when your code modified the runner's state in that iteration. For that reason, state changes belong on `tool_use` turns only, behind a check like this:

```csharp
await foreach (var message in runner)
{
    if (message.StopReason != "tool_use")
    {
        continue; // leave state untouched
    }

    // Change state here.
}
```